An engineering manager, Beatriz, has been asking around in chat to learn who set up an access rule for a contractor's build system and when someone last changed it. Nobody remembers.

The rule itself carries this information. The Claude API's Get Federation Rule endpoint, `GET /v1/organizations/federation_rules/{federation_rule_id}`, returns the federation rule, an authorization rule binding an external OIDC identity to Anthropic, with three pairs of timestamp and actor fields. They are `created_at` with `created_by_actor_id`, `updated_at` with `updated_by_actor_id`, and `archived_at` with `archived_by_actor_id`. This excerpt uses sample values:

```json
{
  "created_at": "2024-10-30T23:58:27.427722Z",
  "created_by_actor_id": "created_by_actor_id",
  "updated_at": "2024-10-30T23:58:27.427722Z",
  "updated_by_actor_id": "updated_by_actor_id",
  "archived_at": "2019-12-27T18:11:19.117Z",
  "archived_by_actor_id": "archived_by_actor_id"
}
```

Beatriz needs the rule's `fdrl_` ID and an OAuth access token with the `org:admin` scope. An Admin API key will not be accepted.